"Something went wrong" is all a freight-tracking assistant ever hears back when a shipment lookup fails. The developer wrapped the lookup function in a catch-all that swaps every exception for that sentence, so a mistyped tracking number and a carrier outage look identical.

For tool use on the Claude API, the guidance is to handle errors gracefully and return informative error messages so Claude can adapt. A tool is a function the application runs on Claude's behalf, and when it fails, the returned message is what Claude has to work from. A generic sentence gives it nothing to act on.

The handler should still catch the failure, then report what happened. "No shipment found for that tracking number; ask the customer to recheck it" points toward one next step. "Carrier service timed out; the number was not checked" points toward another, such as trying again or explaining the delay.